**Defining what a skill should do before coding it**

A user says "help me plan this sprint"; the steps are to fetch project status from Linear via MCP, analyze team velocity and capacity, suggest task prioritization, and create tasks in Linear with labels and estimates; the result is a fully planned sprint. That trigger, steps and result pattern is the sample use case in Anthropic's "The Complete Guide to Building Skills for Claude." It asks for two or three such cases before any code, shaped by the user's goal, the workflows involved, the built-in or MCP tools required, and the domain knowledge or best practices to embed.